**Why does `estimated_tokens` jump up and down? Isn't it a running total I can bill from?**

*I turned on the `thinking-token-count-2026-05-13` beta header for the Claude API and display the latest value, but it sometimes shrinks. I also planned to use it for cost tracking.*

Both assumptions need adjusting. The `estimated_tokens` field on a `thinking_delta` stream event is an increment: it gives the approximate count of reasoning tokens since the previous estimate. To get a running total, sum the values as they come in. For example, estimates of 150 and then 90 mean about 240 so far. A `null` value means that the event holds no estimate, so skip it when adding.

These beta figures are approximate and are meant for showing progress. The number of tokens you are billed for is in `usage`.